**Q: Can someone paste a working docker-compose file for a Claude Code self-hosted runner?**

This Compose service runs one runner, the process that executes Claude Code cloud sessions inside your network. Self-hosted environments are in public beta on Team and Enterprise plans.

```yaml
services:
  claude-runner:
    image: <your-registry>/claude-runner:latest
    command:
      - self-hosted-runner
      - --environment-secret-file
      - /run/secrets/environment-secret
      - --capacity
      - "4"
      - --base-dir
      - /workspace
    secrets:
      - environment-secret
    restart: always
    stop_grace_period: 90s

secrets:
  environment-secret:
    file: ./environment-secret
```

Replace `<your-registry>` with your own registry. The Compose secret `environment-secret` is read from the local file `./environment-secret`, and the runner loads it from `/run/secrets/environment-secret`. The `restart: always` policy brings the runner back whenever it exits, and `stop_grace_period: 90s` gives it time to shut sessions down. Use this recipe for evaluation, because Docker restarts the same container with its filesystem intact.